**Design note: from first draft to committee materials in Claude**

Once Claude has produced a Word investment memo from connected financial data, the conversation can continue to refine and extend it. The workflow uses capabilities available to Claude Enterprise customers, and its data connectors may require provider subscriptions or licenses. This note sets out one sensible order for the follow-up work.

**Review the real file first.** The preview shown in the chat may omit the final typography, spacing hierarchy and formatted tables. Downloading and opening the document reveals the complete output, and editing can continue from there.

**Deepen the valuation next.** Claude can add the calculations and assumptions behind the price target and show how the valuation changes under different scenarios. One prompt covers both the discounted cash flow (DCF) math and a sensitivity table:

> Show me the DCF math step-by-step: revenue assumptions, margin projections, discount rate, terminal value. Then create a sensitivity table showing how the target price changes if growth rates or margins differ from base case by 5 percentage points.

**Build the slides last.** Claude can turn the written memo into a PowerPoint presentation for the committee meeting, restructuring the content and creating charts to illustrate key findings. A request can fix the slide count and the subject of each slide. A 6-slide deck, for example, might run through a title slide with the recommendation, a business model overview, a competitive comparison with charts, financial performance trends, a valuation summary, and the investment thesis.